`auto` hands the decision about a tool call to the server. It is one of three permission policy types in Claude Managed Agents (beta), next to `always_ask` and `always_allow`. For a given call, the server reaches one of three results: it allows the call, denies it, or asks you. The checks that `auto` performs aren't billed on Anthropic-hosted Claude Managed Agents. Because allowing is a possible result, `auto` can run a call without approval, so use `always_ask` if a person must approve each one.